All afternoon, a bike-share company's reporting agent has queried trip data, and dozens of turns now sit in the prompt cache. Then the database owner asks for safer queries and mentions that the analysis window closes at 17:00.

Putting the rule into the top-level `system` field would make the Claude API reprocess the entire history. On Claude Opus 5.6 and other supported models, a mid-conversation system message avoids that, because it joins the end of `messages`:

```python
messages.append({"role": "system", "content": "From now on, write all SQL as parameterized queries."})
```

A new persona can be introduced mid-session the same way. The 17:00 cutoff is a second use: per-turn context that must carry system-level weight. A session deadline, a freshness note or a tool-availability change shifts too often to live in the cached prefix, so it travels as an appended system message too.